**A bare `ant apply`**

A bare `ant apply`, run with no arguments, is how the assistant-ui × Claude Managed Agents quickstart updates its agent after the first setup. The developer edits the agent's file, `agents/spreadsheet-analyst.md`, and then runs:

```bash
ant apply
```

This publishes a new version of the same agent. The next session uses that version.